Midway through a rubric-graded task, a developer may notice that the agent is taking a report in an unwanted direction. Claude Managed Agents (beta) lets the client correct course without ending the outcome, as such a task is called. The agent needs no encouragement, as it works until the result is terminal, so "keep going" prompts should be left out. The correction is refused when the session is waiting on the client (`requires_action`, usually relaxed by async tools) or paused at its budget (`budget_reached`). Otherwise it travels as an ordinary `user.message` event.